# Worked example: launching the Claude sign-in option on a connector

Priya maintains a remote MCP connector with a Verified listing and wants new users to sign up with their Claude account, a beta option. Of the five setup steps, she has finished three: her OAuth app exists in the Claude Console, her sign-in code is written, and her connector is tested. Publishing the app and submitting the sign-in option remain, and Anthropic reviews both. The Console can offer a way to submit the two together; Priya follows the standard order, in which the option is submitted after the app is live.

**Publishing.** Her app is still in testing, so she publishes it for review, the step that lets any Claude user sign in. She holds off on the last step until the app's status shows **Active**.

**Submitting.** With the app **Active**, she does the following:

1. Makes the Claude button on her login page visible to everyone
2. Switches to her organization's default workspace in the Claude Console
3. Opens the app from **OAuth apps** and goes to its **Settings** tab
4. Clicks **Submit for review** under **Connectors** and selects the connectors whose servers use this app

**Waiting.** The connector's status shows in the same place, under **Connectors**. When it reads **Live**, the **How do you want to sign in?** dialog box reaches her users within about 2 hours. Two statuses therefore matter: **Active** describes the OAuth app, and **Live** describes the connector's sign-in option.

Priya tells her support team where the dialog box shows: on claude.ai and in Claude Desktop for Free, Pro, Max and Ultra plans, and for Team members when they first connect. Enterprise plans see it only on the test page, and the Claude mobile apps don't show it.